**Threat model sketch for an MCP tunnel on Claude Platform**

An MCP tunnel (research preview) lets Claude reach Model Context Protocol servers inside your private network. Two components run on your side: cloudflared, Cloudflare's outbound connector, and Anthropic's proxy, which routes each request to the right upstream MCP server. The scenarios below show where protection holds and where it depends on you.

*The transport provider observes the connection.* Cloudflare supplies the outbound transport and acts as a subprocessor for the research preview. MCP request and response payloads are unreadable to it. It does receive the egress IP address of the machine running cloudflared, a cloudflared host fingerprint, timing and byte-volume of connections, and the `*.tunnel.anthropic.com` subdomain your tunnel was assigned. Its use of that telemetry is restricted by its agreement with Anthropic.

*An attacker steals two secrets.* Someone holding your tunnel token together with one of your TLS private keys could pose as your proxy and read MCP request payloads. Both count as high-value secrets, and guarding them is your organization's job.

*An upstream server expects callers to log in.* The tunnel delivers encrypted traffic but presents no credentials to the server, whether the call comes from Claude Managed Agents or the Messages API. Provide OAuth or bearer credentials as you would for any MCP server. With the MCP connector in the Messages API, that means the `authorization_token` option in `mcp_servers`.

*Claude is pointed at the wrong tunnel or proxy.* Anthropic covers this ground in three ways: it controls access to tunnels, it validates your CA certificate before connecting to your proxy, and it ensures Claude sends requests only to tunnels owned by your organization.